Claude usernames, the unique public @names in beta on Ultra plans, follow fixed format rules. A username must be 2 to 30 characters long and can include lowercase letters, numbers, and single hyphens. It needs at least two letters, it must start and end with a letter or number, and it can't have more than six digits in a row. Once chosen, a username can't be changed.